**Prompt evaluation pipeline (Claude Academy, "Claude with Amazon Bedrock")**

A prompt evaluation pipeline, as the Claude Academy course "Claude with Amazon Bedrock" builds it in Python, is a four-step workflow for testing a prompt. It starts from a dataset of test cases and takes them one at a time. Each test case is merged with a prompt template, which is a prompt with a placeholder for the test input. The filled-in prompt goes to Claude, and Claude's reply is handed to a grader, the component that evaluates the output and assigns it a score.